An author drafting an Agent Skill for Claude might label it `Sales_Report Builder`. That label has three kinds of disallowed characters: uppercase letters, an underscore and a space. Rewritten as `sales-report-builder`, it fits the permitted set of lowercase letters, numbers and hyphens. The author still has to confirm that the label runs to 64 characters or fewer, holds no XML tags and avoids reserved words. These are the validation rules for `name`, a required field in the YAML frontmatter of the Skill's main file, `SKILL.md`.